**`rule_name`, `reminder`, `regex`, and `substrings`**

These four fields define a custom rule in `.claude/security-patterns.yaml`, the file that extends the per-edit check of Claude Code's security-guidance plugin. `rule_name` is a string identifier shown in the warning. `reminder` is a string of warning text appended to Claude's context, capped at 1 KB. `regex` is a Python regex string matched against the edited content. `substrings` is a list of literal substrings. Provide either `regex` or `substrings`.

```yaml
patterns:
  - rule_name: tenant_unfiltered_query
    regex: "\\.objects\\.all\\(\\)"
    reminder: "Multi-tenant code must filter by org_id."
```